Omar's manager sends him dozens of emails a day, and only those marked as pressing in the subject deserve an interruption. His mail filter flags everything from her.

The email-agent demo (anthropics/claude-agent-sdk-demos, the Claude Agent SDK demos repository) includes an example listener, a TypeScript script run on incoming mail, that checks both sender and subject:

```typescript
import type { ListenerConfig, Email, ListenerContext } from "../types";

export const config: ListenerConfig = {
  id: "boss_urgent",
  name: "Boss Urgent Watcher",
  enabled: true,
  event: "email_received"
};

export async function handler(email: Email, context: ListenerContext): Promise<void> {
  if (!email.from.includes("boss@company.com")) return;

  const subject = email.subject.toLowerCase();
  if (!subject.includes("urgent") && !subject.includes("asap")) return;

  await context.notify(`Urgent from boss: ${email.subject}`, {
    priority: "high"
  });

  await context.starEmail(email.messageId);
}
```

The handler returns early unless the sender includes "boss@company.com" and the lowercased subject contains "urgent" or "asap". A matching email produces a high-priority notification and gets starred. Omar would substitute his manager's address.